While checking a Claude Enterprise MCP tunnel image before deployment, a developer at a hotel booking service sees cosign, the release verification tool, print `no signatures found`. He is unsure whether the image is bad or his command is wrong.

Three checks come first for this error:

- cosign is version 3 or later.
- The address being verified is the public one on `us-docker.pkg.dev`.
- The digest matches the one in the MCP tunnel releases list.

With those confirmed or corrected, he verifies again. If `no signatures found` still appears after the three checks, he contacts his Anthropic account team. The account team is also the route for any cosign error other than this one and `tuf refresh failed`, which has its own fix. Until verification passes, he doesn't install or run the image.